JWTs (JSON Web Tokens) for the Xsolla Store, Pay Station, webhooks and a partner's own backend come from Xsolla's player identity layer, which goes by two names: Xsolla Login and NewID. The Xsolla AI Toolkit plugin in the Claude marketplace has a skill that integrates this layer and includes Publisher Account configuration in its scope. Its name is login-setup.